Compliance protocols ensure that an organization's use of AI meets regulatory requirements across all relevant jurisdictions. Anthropic's Enterprise AI Transformation Guide names them as one of the four critical components of an AI governance framework. The range it describes runs from GDPR in Europe to the industry-specific regulations that apply in healthcare and in financial services.